**Tagged my existing Key Vault key with the Anthropic org tag. That's the whole Azure side for Claude CMEK, right?**

Not yet. When you reuse an Azure Key Vault key as a customer-managed encryption key (CMEK) for Claude, adding the tag `anthropic-org-<ORGANIZATION_UUID>=true` stands in for creating a key and for nothing else. Two Azure steps remain. First, create Anthropic's service principal, `anthropic-cmek-client-us`, in your Entra tenant:

```bash
az ad sp create --id 8635ae1a-3e5d-44e8-a4ed-e0f614466f87
```

If it already exists, move on. Second, assign that service principal the role "Key Vault Crypto Service Encryption User" on the key itself rather than on the vault. Use only this name and client ID, never ones that arrive by email or chat.